# Forum answer: getting a streamed Claude reply to start sooner in Ruby

**Question.** My Ruby app streams answers from Claude Opus 4.6 through the Messages API with adaptive thinking. Thinking text arrives before the answer and I never show it. Can I drop it? We may also move to Amazon Bedrock later.

**Answer.** Set the display value to `"omitted"`. Reasoning blocks and progress update blocks, the two kinds of thinking block, are then empty. The stream sends no thinking text, so the answer starts sooner, and no beta header is involved.

```ruby
thinking = {type: "adaptive", display: "omitted"}
```

Mind the spelling. A plain hash like this one uses `display:`, whereas the typed Ruby class names the field `display_`.

If another code path turns thinking off, remove the key there. Pairing `display` with `"disabled"`, or with the `"between_tools"` type that only Claude Sonnet 5.5 accepts, returns a 400 error. Just `"adaptive"` and the deprecated `"enabled"` type take `display`. The same two types take `block_binding`, a preserved thinking field that requires the `thinking-binding-controls-2026-08-01` beta and that you don't need for this change.

As for the move, thinking has stable status on Amazon Bedrock and Amazon Bedrock (bedrock-runtime). It is also stable on the Claude API, Claude Platform on AWS, Claude Models on Google Cloud (Anthropic managed and Google managed), and Microsoft Foundry. The feature is ZDR (zero data retention) eligible, though restrictions apply to Covered Models.